**Models with a 1M token context window in Claude chat**

Claude Fable 5.2, Claude Fable 5.1, Claude Opus 5.5, Claude Opus 5, Claude Sonnet 5.5, Claude Sonnet 5 and Claude Haiku 5.5 each provide a context window of 1M tokens when a person chats with Claude on a paid plan. The paid plans are Pro, Max, Ultra, Team and Enterprise. The context window is how much content the model can take in, measured in tokens. These figures describe chat only, because Claude Code and Claude Cowork have their own sizes for each model.